A VPC Service Controls egress rule is needed, in addition to ingress rules, when one request from a Claude Tag Google Cloud identity connection uses resources both inside and outside the perimeter. An example is a BigQuery job outside the perimeter that reads a dataset inside it. Allow only the identity that calls the Google API, and only the API and the outside project that the request uses. The rule lets that identity move data out of the perimeter to that project, within its IAM roles.